A site coordinator keeps hearing the same worry from patients: if they say no, or drop out later, will their doctor treat them worse? She wants the protocol to address this and to specify what gets recorded.

Example text in Section 10.1.1.2 of the NIH/FDA clinical protocol template, part of the clinical-trial-protocol skill in Anthropic's anthropics/healthcare GitHub repository, covers both. Participants must be informed that participation is voluntary and that they may withdraw at any time "without prejudice." Staff emphasize that the quality of their medical care will not be adversely affected if they decline. On records, the consent process is documented in the source document, including the date, and the form is signed before any study-specific procedures. Each participant receives a copy for their records. The wording is a guide, so she can customize it for her trial.